Keeping Claude Enterprise group membership up to date through the Admin API means adding and removing group members, and sometimes creating, renaming or deleting the groups themselves. All of those changes fall under one Enterprise Admin API key scope, `write:rbac_groups`. Viewing the groups and their current members is granted by the matching read scope, `read:rbac_groups`.